**Why make me approve one cheap image in QuickDesign? What's actually at stake?**

The expensive step that comes after it. By the QuickDesign skill's figures, a banana edit (an image edit made with Nano Banana) costs about 12-48 credits and takes 30-60 seconds. Seedance reference-to-video (R2V), which uses that image as its reference, costs about 400-600 credits and takes 3-5 minutes. A wrong edit caught early loses only the 12-48 credits or so, while the skill says that one which goes through Seedance costs 50× more. Because of that asymmetry, the skill describes the 30-second pause for visual approval as "cheap insurance."